**Does everyone need to restart after a retention change?**

Wei works the help desk at a logistics firm. An administrator has just lengthened how long idle sessions are kept, and Wei is drafting a message that asks staff to quit and reopen the app.

No restart is needed. A running Claude Desktop on third-party (3P) app finds a changed retention period, such as a new `codeSessionRetentionDays` value, by itself. For a change on a server, it does so at its next configuration check, every 10 minutes by default. For a change to an MDM profile, it does so once the profile reaches the device. From then on it stops deleting under the old period.

Until the app has found the change, it can still delete sessions under the old period, and deleted sessions can't be recovered.